Adding a comment to a task in an Astravue workspace from Claude corresponds to the tool `astravue_add_task_comment`, while tagging a task corresponds to `astravue_add_tag_to_task`. A dependency is added with `astravue_add_dependency`, and a project member with `astravue_add_project_member`. All four tools are part of the Astravue App listed in the Claude marketplace.